**`policy-limits.json` is on my machine but not my friend's. Why?**

*We both use Claude Code. I also have a `policy-limits.json.stamp.json`, and both disappeared when I logged out. Bug?*

All of that is expected behavior. `~/.claude/policy-limits.json` is a cache of your organization's feature policy settings, and it's present only for some account types, which is why your friend may not have one. Claude Code refreshes it automatically.

The second file, `policy-limits.json.stamp.json`, is a sidecar that records which account or API key the cache belongs to. Claude Code deletes both files when you log out. The age-based retention sweep governed by `cleanupPeriodDays` isn't what removed them, since it doesn't touch this cache.